An assistant principal has five minutes at a staff meeting to answer a question teachers keep raising: what is this technology actually good at right now? Her notes are a jumble of anecdotes, and she wants a short list she can stand behind.

The lesson "AI capabilities and limitations" in Claude Academy's AI Fluency for K-12 Educators course supplies one. It names three current capabilities of generative AI, meaning AI that creates new text, images or code:

- versatility across tasks
- conversational awareness
- the ability to connect with external tools

She can organize her five minutes around these three items and sort the staff's anecdotes under them. The lesson pairs the capabilities with current limitations (knowledge cutoff dates, potential hallucinations, context window constraints and challenges with complex reasoning), so a fair summary for her staff covers both lists.